An Enterprise Admin API key that already carries the `write:claude_tag` scope could do more after December 22, 2026. With it, a Claude Enterprise organization can manage service credentials for a Claude Tag Bundle and edit the bundle's allowed or blocked domains. The endpoints are in beta, requests to them must include the `experimental-claude-tag-2026-10-21` beta header, and they are part of the Claude Tag API.